If you want a website password stored in Claude to be protected by a key Anthropic doesn't hold, the permission mode you pick matters. Only one of the two modes puts an extra AES-256-GCM layer on the password, and the key for that layer is unlocked by your passkey, which you confirm with your face, fingerprint, screen lock, or phone. That mode is "Ask every time." The other, "Always allow," stores the password encrypted with a key Anthropic holds. Both belong to saved logins, a beta feature reaching Pro, Max, and Ultra plans gradually in the US.